**Q: I'm new to the Claude for Manufacturing plugin. Where does the daily production report get its rules about suggesting schedule changes?**

They live in a reference file called `reschedule-scope.md`, part of the `daily-production-report` skill in Anthropic's anthropics/claude-plugins-official repository on GitHub. The full path is `plugins/claude-for-manufacturing/skills/daily-production-report/reference/reschedule-scope.md`. Its opening instruction to Claude reads: "Load this before proposing any schedule move."

Check the plugin's status before depending on it. The README describes Claude for Manufacturing as a reference implementation that is not actively maintained or monitored and is not accepting contributions. Issues and pull requests may not receive a response, and the project is provided AS IS, without warranty.